Editors at a comic-book publisher want to set up a lettering-check agent from a browser, so a developer has begun sketching an internal web app with its own login. She also needs a key for the machines that will run the agent's tools.

Self-hosted Claude Managed Agents covers both. The server provides a console, a webpage at the server's address. People sign in there through your identity provider, then create agents and run sessions, which removes the need for the home-made app.

The key comes from the admin CLI, `cma-server-admin`, which creates environments and their environment keys. Workers that poll the server hold an environment key, and it authenticates them for one environment's work queue and that environment's sessions. The CLI runs on Linux (x86-64 and Arm) and on macOS with Apple silicon, so her Apple silicon laptop qualifies.